A TypeScript program that needs to send events to a Managed Agents session, list that session's events, or stream them does all three through one beta namespace of the Anthropic TypeScript SDK. The session is identified by passing `sessionID` first, whichever operation is chosen. Sending is done by `send`, listing by `list` and streaming by `stream`, and the three methods live under `client.beta.sessions.events`.

```
client.beta.sessions.events.send(sessionID, { ...params })    // send events
client.beta.sessions.events.list(sessionID, { ...params })    // list events
client.beta.sessions.events.stream(sessionID, { ...params })  // stream events
```